**Code review: one shared `thinking` object for every Claude model**

The pull request adds this fragment to every Claude API request, whichever model is selected:

```json
"thinking": {
  "type": "adaptive",
  "budget_tokens": 8000,
  "display": "updates"
}
```

**Comment 1, `budget_tokens`.** Adaptive thinking, in which Claude can skip thinking on requests that it can answer directly, accepts no token budget. This line will draw a 400 reading `thinking.adaptive.budget_tokens: Extra inputs are not permitted`. Delete the field and set effort in its place.

**Comment 2, `display`.** The value `"updates"` asks for progress updates, and the client never sends the beta that it requires, `thinking-display-updates-2026-08-18`. The API will reply `thinking.{type}.display: Input should be 'summarized', 'omitted'`, the same error that a misspelled value gets. Either add the beta or choose one of the two listed values. If the team later switches to `"titles"` for thinking titles, note that it has its own beta, `thinking-display-titles-2026-12-01`.

**Comment 3, `type`.** Hard-coding adaptive thinking assumes that every configured model has it. A model that has extended thinking alone returns `adaptive thinking is not supported on this model`. Extended thinking is deprecated, so plan a move to a model with adaptive thinking and treat extended thinking as a stopgap until then.

**Comment 4, avoid guessing.** The Models API reports the accepted values in `capabilities.thinking.types`. Read that field for the selected model and pick `type` from it.

For a model that supports adaptive thinking, this version needs no beta:

```json
"thinking": {"type": "adaptive", "display": "summarized"}
```